A reporter covering regional business news hears that an AI company held free training for local owners in Baton Rouge and wants to know whether it was a one-off event or part of something larger.

It was one stop on the Claude SMB Tour. Over the six weeks after Anthropic launched Claude for Small Business, a Claude Cowork plugin for small business back-office work, Anthropic's team and its build partner Tenex ran free, half-day workshops in ten places: Chicago, Tulsa, Dallas, Hamilton Township in New Jersey, Baton Rouge, Birmingham, Salt Lake City, Baltimore, San Jose and Indianapolis. Lina Ochman, Anthropic's Head of U.S. SMB, described the tour in her September 10, 2026 article "What 1,000 small business owners taught us about AI," which dates the plugin's launch to May.